CC0 1.0, a public-domain dedication, requires no attribution, yet the retail storefront in anthropics/commerce-agents still records where its product images came from. The purpose of that record is provenance. Each picture under `examples/retail/storefront-web/public/products/` either carries the CC0 1.0 dedication or is a public-domain work, and the listed origins are flickr and rawpixel pages. For example, `AR-1002.webp`, used for the fictional ACME Signature 15-Bar Espresso Machine with Steam Wand, is traced to flickr with Rawpixel Ltd as creator. The document holding this record is `IMAGE-CREDITS.md` in the same directory.